**Q: Won't any change to how we send history alter Claude's answers? I'm nervous about this preserved-thinking work.**

Most fixes won't. Preserved thinking, on Claude API models such as Claude Fable 5.2, requires replayed `thinking` blocks to match the unchanged system prompt, tools and earlier messages. The usual fix changes how the history is carried between requests, not what the model is told, so it preserves behavior by construction.

Three kinds of fix are exceptions:

- replacing a compaction scheme
- choosing to drop thinking at a boundary
- changing what Claude is told or trusts

Check those against your project's eval, test suite or outcome checks for its model calls. A safety fix is never held back to wait for that eval.